`voice:pushToTalk` is Claude Code's voice dictation key action, and the best key for it depends on the mode. In hold mode (record while the key is down), avoid a bare letter such as `v`: hold detection depends on key-repeat, so the letter gets typed into the prompt during warmup. `Space` is suitable, and a modifier combination like `meta+k` begins recording on the first keypress without any warmup. Tap mode (press to start, press to send) has no warmup, so most keys are fine. Keys that never reach terminal applications can't be bound; trying `Caps Lock` produces an error.